New users of a plugin often face two problems: they don't know what to do first, and they don't know what the plugin can do. Anthropic's privacy-legal plugin, part of claude-for-legal, calls these the cold-start problem and the value-prop problem, and it says that a single offer solves both. That offer is a specific list of the plugin's strongest privacy tasks, presented after the team's practice profile has been written. It is omitted if the user has already named a concrete first task. The instruction comes from the plugin's cold-start-interview skill.